Retiring a Claude Platform workspace from Python code takes one Admin API call and the workspace's ID. The step is permanent. In the response you get the workspace object back, and you can read `archived_at` along with `id` from it. With an Admin API key in `ANTHROPIC_API_KEY`, the Anthropic Python SDK method to use is `archive` on `client.organization.workspaces`:

```python
client = anthropic.Anthropic()
archived = client.organization.workspaces.archive("wrkspc_01JwQvzr7rXLA5AGx3HKfFUJ")
print(archived.id, archived.archived_at)
```